AI Fluency for Scientists (beta) on Claude Academy lists three abilities that learners have by the end of the course. They can get help analyzing sensitive data without sharing that data. They can ask for answers that are checkable, with the code, assumptions and sources shown. They can also hand off a whole workflow and test whether the result deserves trust.